Enrichr MCP Server, a Claude marketplace plugin for gene set enrichment analysis using the Enrichr API, lists "Multi-Library Enrichment Analysis" among its features: it can query multiple Enrichr libraries simultaneously. A second listed feature, "Comprehensive Library Support", describes access to hundreds of gene set libraries, including GO, pathways, diseases, tissues and drugs.